Cleanup code that strips empty blocks or tidies old turns works against Claude Mythos 5.2. An empty `thinking` block still has to be sent back as received, like every other `thinking` block, on every turn. History should only grow at the end, which has the side benefit of a warm prompt cache. To learn whether self-assembled `messages` break these rules, run Anthropic's test for edited earlier turns against `claude-mythos-5-2`. The items to fix are reported as `prefix_binding_mismatch` entries.